"Which team's usage grew fastest this quarter?" is the kind of question an admin can ask directly about an organization's Claude usage, with no need to pull a full report. "Who are our top spenders this month?" is another example from Anthropic. The Claude Enterprise feature that takes such plain-language questions from admins is called analytics chat.